`tasks:read` and `tasks:read:admin` are classic Zoom OAuth scopes in the Tasks category. The first is for getting a user's tasks and the second for getting an account's tasks, and both are associated with "List tasks" and "Get task details". Deletion is kept apart in `tasks:delete` and `tasks:delete:admin`, each tied to the "Delete a task" API. The Zoom plugin in Anthropic's knowledge-work-plugins repository lists these mappings in its classic scopes reference.